The claude-for-msft-365-install plugin stands apart from the agents and vertical plugins of Claude for Financial Services (anthropics/financial-services). The README calls it "the on-ramp that gets the add-in deployed in a tenant," referring to the Claude Microsoft 365 add-in. Once that deployment is done, the agents and skills from the repository are what runs inside the add-in.